**Q: We have no telemetry collector, just a gateway in front of our model provider. Can we still break down Claude Desktop on 3P costs by client there? And could we use that value to control access?**

You can get the breakdown. Give the usage tag (beta) a `header` in the `usageTags` setting, which requires Claude Desktop 19.28495.1 or later:

```json
{ "name": "client", "header": "X-Client" }
```

Each model request of a tagged chat, task, or Code session then carries the value, for example `X-Client: Acme`, with or without a collector. One exception is a Code session that a launcher starts, which doesn't send the header.

Don't grant access by this header, because it holds whatever the user chose. Also don't name a header that carries a credential, such as `Authorization`.